A training coordinator at an insurance brokerage wants to see what agents actually ask Cowork so she can build better example prompts, but the usage records show only metadata. Cowork monitoring, the OpenTelemetry export for Team and Enterprise plans, can also carry content such as user prompt text, model response text, and tool inputs. Two settings choose which content the collector receives:

- **Content capture**: checkboxes in **Organization settings > Data and privacy**, set once for the organization
- `otlpContentCapture`: a managed configuration key, also called a device policy, deployed to each user's device

She asks an Owner to select **User prompts**, which also selects **Claude's responses**. The checkboxes aren't available to every organization yet. If they don't appear, IT deploys the key to each device with its device management tool, using the matching `userPrompts` category.